Logs from a real estate research agent show an odd pattern. In a single turn, Claude asks for a listing lookup and a full neighborhood valuation. The lookup is done almost instantly, yet Claude sees nothing until the valuation completes minutes later.

That is how ordinary tool results work on the Claude Messages API: Claude gets none of a turn's results until the slowest call has returned. Async tools remove this bottleneck. The application returns the listing normally and answers the valuation at once with a `tool_result` whose `status` is `"running"`, so Claude keeps working with what it has:

```json
{ "role": "user", "content": [
  { "type": "tool_result", "tool_use_id": "toolu_01", "content": "3 bedrooms, listed 12 days ago." },
  { "type": "tool_result", "tool_use_id": "toolu_02", "content": "Valuation started.", "status": "running" }
] }
```

A later `tool_result` for `toolu_02` brings the valuation. The wait tool (`{ "type": "wait_20261101", "name": "wait" }`) has to be declared in `tools`.